**Q: I assumed any Entra ID sign-in for Claude Desktop on 3P with Microsoft Foundry means checking and prepping every machine in the fleet. Is that right?**

Only for one of the three sign-in flows. The device-code flow and the browser flow need no per-device preparation, so distributing the managed configuration is enough on the device side. The broker flow, selected by setting `inferenceFoundryAuthFlow` to `broker`, is the exception. It signs users in through the operating system's native Microsoft identity broker, which means every device has to meet the OS identity broker's platform requirements. If you choose `broker`, check your machines against those requirements before the rollout. With device code or `browser`, you can skip that check.